An independent developer wants to copy the query string code from the anthropics/anthropic-sdk-typescript repository, change it, and ship it in a compiled desktop tool. He also plans to publish his source. May he do that?

That code lives in `src/internal/qs`, a vendored copy of neoqs, and `src/internal/qs/LICENSE.md` is the BSD 3-Clause License. It permits redistribution and use in source and binary forms, with or without modification, provided three conditions are met:

1. His published source must retain the copyright notice, the list of conditions and the disclaimer.
2. His compiled tool must reproduce those same three items in the documentation and/or other materials provided with the distribution.
3. He may not use the name of the copyright holder or the names of its contributors to endorse or promote his derived product without specific prior written permission.